**Working with a picture that a connected tool produced**

Marguerite designs interfaces and has connected Claude Code to an MCP server whose tool returns screenshots of her pages. She wants Claude to process one of those images with a shell command, which means the image has to exist as a file.

Since Claude Code 2.1.283, images returned by MCP tools are also saved to a file. Bash, Read and other tools can then open them.

Her server offers a long list of tools, and one of them seems unavailable to her. The same release improved the `/mcp` tool list: it shows more tools at once, and it scrolls with the page keys and the mouse. Tools that her organization blocked are marked with a warning icon, so Marguerite can run `/mcp` and see whether that is the reason.